When an engagement ends, the commercial-legal plugin from anthropics/claude-for-legal keeps its files and relocates them: the folder `matters/<slug>/` ends up at `matters/_archived/<slug>/`. Before the move, the matter-workspace skill checks that the folder is there and adds a "Closed" entry, dated today, to the matter's event log at `matters/<slug>/history.md`. Should the finished matter be the one currently active, `Active matter:` changes to `none — practice-level context only`, which leaves no matter selected. A practitioner starts this sequence with the `close` subcommand and the matter's slug, its lowercase hyphenated name:

```
/commercial-legal:matter-workspace close <slug>
```